**Q: `mcpFileMentionsEnabled` is true in Claude Desktop on 3P, but @ lists no files. Why?**

Three conditions keep the list empty even with that key on:

- `mcpPersistentAlwaysAllowEnabled`, the key that offers "Always allow" for MCP tools, is `false`.
- The server's `toolPolicy` blocks the search tool or is set to ask for it.
- The organization is an Admin Console organization under HIPAA.

If none of these applies, check the servers. The feature, available since version 20.12914.0, lists a member's own Google Drive and Box files only where `managedMcpServers` has them at Google's or Box's address. Google Drive also counts behind your gateway or on a server of that name.